**Autocomplete isn't helping. What are the MCP converter functions called in Anthropic's TypeScript SDK?**

There are four, and they need both the Anthropic SDK and the Model Context Protocol (MCP) SDK installed:

```bash
npm install @anthropic-ai/sdk @modelcontextprotocol/sdk
```

These client-side MCP helpers convert objects from your own MCP client into Claude API types:

- `mcpTools(tools, mcpClient)` converts MCP tools for `client.beta.messages.toolRunner()`, which handles tool execution automatically.
- `mcpMessages(messages)` converts MCP prompt messages to Claude API message format.
- `mcpResourceToContent(resource)` turns an MCP resource into a content block.
- `mcpResourceToFile(resource)` turns an MCP resource into a file object for upload.

Note the plurals: in TypeScript the first two helpers take `tools` and `messages`, whereas the resource helpers each take a single `resource`.